Keeping a dictionary of prompts keyed by label makes it easy to pair each batched Claude API outcome with its origin. The Message Batches API, which processes Messages API requests asynchronously, returns with every result the identifier supplied at submission. Iterating `client.messages.batches.results(message_batch.id)` in the Anthropic Python SDK exposes the `custom_id` of the originating request as `result.custom_id`.

```python
prompts = {
    "request-1": "Summarize climate change impacts",
    "request-2": "Explain quantum computing basics",
}
for result in client.messages.batches.results(message_batch.id):
    print(prompts[result.custom_id], result.result.type)
```